**`agent_id` and `teammate_id` in Agent results**

`agent_id` for an in-process teammate changed meaning in Claude Code 2.1.290 (October 5, 2026): in Agent results, it became the teammate's agent ID. The teammate's `name@team` address stayed in `teammate_id`. The same release also stopped TeammateIdle hooks from firing from that teammate's subagents or forks.